**Questions and Answers: Team Workflow Signals in claude-automation-recommender**

The claude-automation-recommender skill, from Anthropic's claude-code-setup plugin, matches signs of a team's workflow to Claude Code automations.

**What does a test setup lead to?** Jest, pytest or Playwright configs inform testing hooks (automatic actions on tool events) and subagents (parallel reviewers). A test suite also suggests creating a user-only gen-test skill with example tests.

**How are CI/CD and pull requests handled?** GitHub Actions or CircleCI point to the GitHub MCP server, which covers issues, PRs and actions. Two user-only custom skills fit as well: pr-check with a checklist, and release-notes with git context. For Git commits, the commit skill comes from the commit-commands plugin.

**What about issue tracking?** Linear or Jira references indicate an issue tracker MCP, and Linear MCP handles issue management for Linear users.

**Which operational MCP servers appear?** These external integrations include AWS MCP for cloud resource management, Docker MCP for container management, Sentry MCP for error investigation, Slack MCP for team notifications and Memory MCP for cross-session memory.

**Do docs patterns matter?** OpenAPI, JSDoc and docstrings inform documentation skills. API routes suggest api-doc, with an OpenAPI template, which both Claude and the user can invoke.

**Which other custom skills are suggested?** For code style, project-conventions is Claude-only. The user-only list also has create-migration with a validation script, new-component with templates, and setup-dev with a prereq script for onboarding. Skills are created in `.claude/skills/<name>/SKILL.md`.

**Which other skills come from plugins?** The plugin-dev plugin supplies skill-development for building plugins, hookify supplies writing-rules for automation rules, feature-dev supplies feature-dev for feature planning, and frontend-design supplies frontend-design for React, Vue or Angular.